**Q: My understanding is that variable logs in Zoom Contact Center have scopes of their own, separate from the ones for variables. Have I got that right?**

You have. The granular OAuth scopes reference in the Zoom plugin, part of Anthropic's knowledge-work-plugins repository, gives variable logs three endpoints, each with a log-specific scope. Getting a variable log uses `contact_center:read:variable_log:admin`. Listing variable logs uses `contact_center:read:list_variable_logs:admin`. Deleting a variable log uses `contact_center:delete:variable_log:admin`. These appear in the same Contact Center Variables table as the scopes for variables themselves, such as `contact_center:read:variable:admin` for getting a variable, but they are distinct strings.